**Keeping large helper scripts out of the context window**

A very large script read in full can pollute Claude's context window. To avoid that, the webapp-testing skill in Anthropic's anthropics/skills repository has Claude treat its bundled scripts, such as `scripts/with_server.py`, as black boxes that are invoked directly. Reading a script's source code is allowed under one condition: Claude has already tried running it, and a customized solution has turned out to be absolutely necessary. The usual way to learn how a script is used is to run it with `--help` first.